**The value a stream handler must not discard from a thinking block**

A handler that collects only text from a Claude Messages API stream can lose part of a `thinking` block. After the block's `thinking_delta` events, one more delta arrives, and it carries a `signature` that has to stay attached to that block. This holds whether thinking `display` is `"summarized"` or `"omitted"`, so a block with no readable text has it too. The final delta to watch for has the type `signature_delta`.